**Q: Am I right that `debug-model` in the financial-analysis plugin of anthropics/financial-services loads a skill that's also called `debug-model`?**

No, the skill has a different name. The `debug-model` slash command tells Claude to load the `audit-xls` skill, to use it with the scope set to **model**, and then to audit the financial model that the user specified. The instruction in the command file opens like this:

```markdown
Load the `audit-xls` skill with scope **model** and audit the specified financial model
```

So `debug-model` is the name of the command that a user invokes, while `audit-xls` is the name of the skill that Claude is asked to load for the audit. The command ships in the financial-analysis vertical plugin of Anthropic's Claude for Financial Services repository.